Support tickets at a scheduling company say only "setup didn't work." Lena, who maintains the company's Claude connector, finds that her server turns down some administrators with an empty response, so they never learn the reason.

Express admin setup for Enterprise Managed Auth (Claude Team and Enterprise plans) defines how to refuse. In this flow an administrator clicks **Connect**, and Claude sends the organization's issuer URL to her setup endpoint. To turn the request down, the endpoint changes nothing and returns a `4xx` status with `error` and `error_description`, which Claude shows to the administrator.

Two error values cover the named cases:

- `access_denied`: the user doesn't administer the workspace, meaning the customer's tenant in her product.
- `issuer_in_use`: another customer's workspace has already registered that issuer.

Lena should write each `error_description` for the administrator who will read it in Claude.